# How to examine an HTTP server's identity and OAuth state in the MCP Inspector TUI

These steps apply to HTTP and SSE servers in the MCP Inspector's terminal interface (the TUI).

1. **Point the TUI at the server.** Pick it from a catalog, or describe it with the shared server-selection flags: `--server-url`, `--transport`, `--header`, `-e` and `--cwd`. An ad-hoc server, one given on the command line, can also take `--protocol-era`.
2. **Supply OAuth client details if you have them.** The flags are `--client-id`, `--client-secret`, `--client-metadata-url`, `--client-config` and `--callback-url`.
3. **Connect with `c`.** The key connects a server only while it is disconnected.
4. **Open Info with `i`.** The tab shows the server's name, version and instructions, and its configuration with credential headers and URL query tokens masked. It also lists the roots that the client advertises.
5. **Read the Server Card.** Once an HTTP or SSE server is connected, Info reports the card's source, the trust of each `extensionsInfo` entry, and every difference from the live connection. Pressing `c` with the Info pane focused refreshes the card.
6. **Edit roots if needed.** With the Info pane focused, `e` opens them for editing instead of switching to the Events tab.
7. **Open Auth with `a`.** It shows OAuth state for the selected server, including the decoded claims of the access token. Press `x` to change the Use DPoP toggle.
8. **Reset authorization with `s`.** While the Auth pane has focus, `s` runs Clear OAuth State and does not switch to Tasks. Clearing also disconnects a live connection, so press `c` afterward to connect again.